**Q:** I'm embedding srt as a library. How should my code tell apart the different reasons a Linux wrap gets refused?

**A:** Check the error's `.code`. Anthropic Sandbox Runtime (srt) throws its Linux wrap-time profile refusals as a `LinuxSandboxProfileError`, which is exported from the package root, and `.code` carries a `LinuxSandboxProfileErrorCode` that identifies the case. Branch on that value rather than on the message text. In general these errors say that the configuration expands to a profile this host cannot run. Two codes are exceptions: `command_too_long` and `nul_in_path` also fire on what the embedding program passed in, so with those it is worth looking at your own input as well as the configuration.